A skill or agent saved in an engineer's home directory, or in a repo's `.claude/` folder, still loads in Claude Code even when an admin has restricted marketplaces with `strictKnownMarketplaces` and rejected sideload flags with `disableSideloadFlags`. Neither key looks at those places. To block them, add `"strictPluginOnlyCustomization": ["skills", "agents"]` to managed settings. Afterwards Claude Code goes on loading its bundled skills and built-in agents, anything in the managed policy directory, and skills and agents delivered by plugins, with skills-directory plugins excluded from that last group.